gVisor and Kata are the two sandboxed runtimes that self-hosted Claude Managed Agents uses when it is deployed on Kubernetes. Their job is to stand between the commands that an agent runs and the kernel of the node hosting the sandbox, so the two stay separated. Anthropic recommends choosing one of them for a Kubernetes deployment of self-hosted Claude Managed Agents.